One C# handler can cover both ways that the Claude API reports a failure, namely as an error response or as an error event inside a stream. The class for that job is `AnthropicServiceException`. To treat the stream case separately, catch `AnthropicSseException` ahead of it. A request that never got a response because the connection failed is a different matter, and the Claude C# SDK raises `AnthropicIOException` for it.

```csharp
// StreamReplyAsync is a placeholder
try { await StreamReplyAsync(); }
catch (AnthropicServiceException) { /* response or stream event */ }
catch (AnthropicIOException) { /* connection failed first */ }
```